**Q: What would an investment bank or PE shop use Claude for?**

Four use cases appear for investment banking and private equity in Anthropic's guide "Claude for the financial industry": pitch book drafting; comps (comparables) tables and valuations support; CIM (confidential information memorandum) and teaser creation; and LBO (leveraged buyout) model build and analysis. The list is illustrative rather than exhaustive.

The guide describes these teams as spending most of their time on documents that need to be built fast and are reviewed by senior bankers. Anthropic's claim is that Claude speeds up the drafting, saving analysts hours and reducing deal cycle times.